A store manager asks Claude for several related things in Workday at once, and one of them would change a record. She wonders whether her request gets split into many pieces, and whether the change could go through without her being asked.

In the Sana from Workday plugin, the `workday-agent-dialogue` skill covers this moment. It is used at a specific point: after Workday routing has already selected an agent, and before the message to that agent is sent.

Its description gives Claude two instructions in one sentence: "Batch related parts into one message and confirm an agent write with the user." For the manager, the related parts of her request are to travel to the agent as a single message, and an agent write is to be confirmed with her.